**Q: How do I remove a session from agent view? And if stopping it fails, am I stuck with the row?**

Select it in Claude Code's agent view and press `Ctrl+X` to stop it. Press `Ctrl+X` again within two seconds to delete it from the list, or `Esc` to dismiss the confirmation and keep the row.

A failed stop doesn't block deletion. If the stop attempt doesn't work, for example because the background service isn't responding, the confirmation remains active for two more seconds. Pressing `Ctrl+X` then deletes the session, and the delete ends the session's process itself. Agent view is a research preview, so the keys may change.